**Who does what when the alarm goes off**

During a recent scare, Amara, a director of cloud infrastructure security, watched four people wait for someone else to make the first call. The incident turned out to be harmless, but the lost minutes worried her.

Anthropic's "Cyber at the Frontier, Level 1" workshop ends with a part called "plan your first hour." Participants build a first-hour incident response plan, a plan covering the opening sixty minutes of a security incident, and they give it clear owners. The plan is one of the things attendees leave with. Anthropic frames the workshop around speed, saying attackers now run AI agents and that a public patch can become a working attack in hours instead of weeks. Amara could attend the free 90-minute virtual session and come back with a plan that has clear owners.